Before letting associates use Claude to create and archive client folders, a firm's practice manager wants to know what gets checked first and whether files can change without anyone seeing.

The `matter-workspace` skill in Anthropic's `litigation-legal` plugin, which manages a separate workspace for each client or engagement, gives Claude instructions on both points. The first step is to read the practice profile:

```
~/.claude/plugins/config/claude-for-legal/litigation-legal/CLAUDE.md
```

Claude is told to confirm that the `## Matter workspaces` section of that file is populated. This section records whether workspaces are enabled and holds the `Active matter:` line. The last numbered instruction covers writes: "Show the user what changed and confirm before writing." An associate who runs `switch` or `close` should therefore see the change and be asked to confirm it before the file is edited or the folder is moved.